**Is `anthropic-version` mandatory when fetching an external key from the Claude API?**

I've always assumed every call fails without the version header, so I was about to mark it as required in my wrapper for `GET /v1/organizations/external_keys/{external_key_id}`.

For this endpoint it isn't listed as required. The beta Get External Key endpoint, which reads one CMEK external key config from your organization, defines `anthropic-version` as an optional string header. Its reference curl examples all include it anyway, for the direct Claude API, Claude Platform on AWS and Google Cloud alike, with this value:

```
anthropic-version: 2026-10-21
```

In your wrapper, model the header as optional; to match the examples, send `2026-10-21`.